**Our staff keep pasting chunks of internal docs into Claude by hand. Is there a proper way to let it use our knowledge base?**

Yes. Giving Claude access to internal documentation and knowledge bases is one of the use cases for which enterprises build desktop extensions. A desktop extension is an installable package that runs a Model Context Protocol (MCP) server locally and connects Claude Desktop to internal systems.

It suits company knowledge because it can reach internal wikis, Confluence and other systems behind your firewall without exposing them on public infrastructure. It also uses each person's existing SSO and browser sessions automatically. An organization owner can upload a custom documentation extension to the organization.